Nadia uses a screen reader to edit a library newsletter drafted with Claude. She wants to change a line's text style, but pressing Tab from the text never brings her to the formatting buttons.

Claude Docs has a dedicated shortcut for its formatting toolbar:

1. Select some text.
2. Press Cmd+F6 (Ctrl+F6 on Windows) to move focus to the toolbar.
3. Move between buttons with the Left and Right arrow keys.
4. Press Return or Space to use a button, or the Down arrow key to open a drop-down such as text style or list type.
5. Press Escape or Tab to return to the text, with the selection kept.

Focus stays in the toolbar after she uses a formatting button, so she can apply several formats. The usual shortcuts also work in the text, such as Cmd+B (Ctrl+B on Windows) for bold, and a screen reader announces the result.